**Q: How do I put a cost code on a Claude chat?**

In Claude Enterprise's beta of tags on chats and sessions, announced December 11, 2026, there are two ways to start. You can open the + menu in the message box and choose Tags, or you can type this command:

```
/tags
```

Then pick a value, for example a cost code such as CC-1042. These are the steps Anthropic gives for tagging a chat, a Claude Code session, or a Cowork task. Tagging chats and sessions is off by default, so an Owner in your organization has to enable it first.